Hamid maintains mapping tools for a surveying firm and has a large collection of conversion programs to bundle with a skill for Claude. He has seen word counts given for other parts of a skill and wants to know the cap on his extra files.

The skill-creator guide in the plugin-dev plugin (anthropics/claude-plugins-official) gives no cap for them. It describes progressive disclosure, a three-level loading system: metadata is always in context at about 100 words, the `SKILL.md` body loads when the skill triggers and stays under 5k words, and bundled resources load as needed by Claude. The third level is marked "Unlimited*".

The footnote explains why: "Unlimited because scripts can be executed without reading into context window." Hamid's programs in `scripts/` may run without being read, although the guide notes that Claude may still need to read scripts for patching or environment-specific adjustments.